**Q: Two of our teams send an identical prompt to Claude from different workspaces. Same company, so they share one cache entry, right?**

That depends on the platform. On the Claude API, Claude Platform on AWS and Microsoft Foundry, prompt caches are isolated per workspace, so your two teams write and read separate entries even though the prompt bytes match. On Amazon Bedrock and Google Cloud, the isolation is per organization instead. On no platform is a cache shared across organizations.

Keep this in mind when you look at metrics. Traffic for one prompt that is split across workspaces can show a low hit rate while the prompt itself is perfectly stable, so check how requests are distributed before you start rewriting prompt code.